An overnight research agent for a podcast studio runs on Claude Models on Google Cloud (Anthropic managed), the Anthropic-operated platform. The developer wants agent events pushed to the studio's server, API calls traced in a monitoring tool, and control over thinking blocks when history is edited.

None of the three is settled on this platform. Managed Agents webhooks are unconfirmed, meaning not verified either way. Thinking block-binding controls (`thinking.block_binding` and `input_transformations`) are unconfirmed too. For each, the developer checks the feature's documentation page. If no page exists, or it doesn't name this platform, the feature counts as unconfirmed and needs a test before the agent depends on it.

OpenTelemetry tracing destinations for API spans follow a conditional rule: they are available on Claude Models on Google Cloud (Anthropic managed) only if the API tracing documentation page names this platform.